A bootcamp instructor named Grace wants to show her students how to save what Claude Code learned during a working session, and she needs to know the sequence in advance so that she can narrate it.

She plans to demonstrate `/revise-claude-md`, a command in the claude-md-management plugin from Anthropic's claude-plugins-official repository, which updates CLAUDE.md, the project memory file. It gives Claude five steps in order:

1. **Reflect** on what context was missing that would have helped.
2. **Find CLAUDE.md files** and decide where each addition belongs.
3. **Draft additions**, one line per concept.
4. **Show proposed changes**, each with a reason and a diff.
5. **Apply with approval**, editing only the files the user approves.

Grace can point out that editing comes last, after the students have seen the proposals and been asked whether to apply them.